The receptionist at a veterinary clinic is tired of hearing the same phone messages twice. She asks the clinic's IT helper for two buttons: one to mark a message as heard and one to throw it away.

Those two actions need different OAuth scopes, the permission strings an app requests for Zoom API endpoints. The Zoom plugin, a partner-built Claude plugin in Anthropic's knowledge-work-plugins repository, has a granular scopes reference that lists them under Zoom Phone. "Update Voicemail Read Status" uses `phone:update:voicemail`, and "Delete a voicemail" uses `phone:delete:voicemail`. Each appears unsuffixed and with `:admin` and `:master` suffixes:

```
phone:update:voicemail
phone:update:voicemail:admin
phone:update:voicemail:master
phone:delete:voicemail
phone:delete:voicemail:admin
phone:delete:voicemail:master
```

The helper therefore picks an update scope for the first button and a delete scope for the second.